**I'm worried the beta types lag behind. If I move to `client.beta.messages.create`, do I lose the wait tool or have to cast around a missing `status` field?**

No. In both the Python and TypeScript SDKs for the Claude API, the beta types include `status` on tool results and the wait tool, the two pieces that async tools rely on to answer a slow call now and deliver its result later.

An existing async tools program therefore changes in just two ways: the `create` call becomes `client.beta.messages.create`, and the type names become their beta versions, such as `BetaToolResultBlockParam` in Python or `Anthropic.Beta.BetaToolResultBlockParam` in TypeScript. Make the move only when you want a beta feature, such as server-side `fallbacks`, and send that feature's beta header. Async tools alone need neither the beta call nor a header.